**As the platform engineer I have cluster access but no admin role in claude.ai. Can I cancel the previous connect token for our Claude Enterprise MCP tunnel myself?**

No. Revoking a connect token, the credential that the tunnel client in your tunnel stack reads at startup, is a job for an Owner, meaning someone with the Owner or Primary Owner role. Your part is the timing. Move every install of the stack to the new token first, and send the request only when none of them uses the old one, because an install disconnects when its token is revoked. This order is for a planned replacement. If the token leaked, follow the procedure for responding to a leaked credential instead, even on a research preview tunnel.